On Windows, a user of a third-party (3P) Claude Desktop deployment can give Claude a picture of another app's window by choosing that window in the Claude tab's @ menu. This option appeared in v20.24353.0, released on 2027-01-05. An administrator who doesn't want it offered can switch it off by giving the setting `quickEntryScreenshotsEnabled` the value `false`.